**Savri and its Claude Connector**

Savri is a web analytics platform listed in the Claude marketplace on claude.com, under the tagline "Privacy-friendly web analytics, ask in plain English." The platform describes itself as privacy-first. By its own account it is GDPR-compliant by default, uses no cookies, does not store IP addresses and holds no PII (personally identifiable information).

The link between Savri and Claude is the Savri Claude Connector, which exposes 15 tools. These tools do two kinds of work. The first is reading: Claude can retrieve a user's traffic data from Savri, covering visitors, pageviews, top pages, referrers, countries, goals and funnels. The second is changing the setup: Claude can create or delete conversion goals and funnels directly from chat.

Authentication uses OAuth 2.0 with PKCE. In practice this means that the user has no API keys to copy when connecting Claude to Savri.

Savri's listing states two limits on what Claude can reach. One concerns sites: Claude accesses only those sites that the user already has access to in Savri. The other concerns scopes, the permissions that a user grants to the connector. Read scope and write scope are granted separately, and the grant happens at consent time. Permission to read is therefore one decision, and permission to write is another.